**Rows with a project ID and no tag value**

A row with a project ID and no tag value, in a Usage and Cost Analytics API report by project and project tag (beta), holds usage in a project that had no value for the tag when the usage occurred. An upgraded project whose tags weren't copied is one example. Filtering for usage with no value lists only the rows that lack a tag value. If you changed a project's tag recently and the report shows the previous value or none, check it again later.